**Separate storage means a separate Claude for M365 sign-in**

The Claude for M365 add-in requires its own sign-in in any Office app or Office account that has storage of its own. On macOS, for example, each Office app has its own storage, so signing in within Excel does not sign the user in within Word. On Windows, two Office apps can also have separate storage.